`400` from `POST /v1/organizations/plugins/{plugin_id}/versions`, the version upload endpoint of the Claude Enterprise Plugins API, has two causes beyond broken upload requirements. One is that the plugin belongs to a marketplace synchronized from Git, in which case the change has to be made in the repository. The other is a mismatch between the `name` in the uploaded manifest and the plugin's own `name`, which you correct by fixing the manifest `name` and uploading again.